**How to run an AI impact assessment with `/ai-governance-legal:aia-generation`**

The ai-governance-legal plugin in Anthropic's anthropics/claude-for-legal repository provides this command. Pass it a description of the use case or system, or a triage result:

```
/ai-governance-legal:aia-generation "AI résumé screening for HR"
```

The skill is also meant to trigger on phrases such as "impact assessment for", "assess this AI use case", "run an AIA", "generate an AIA", "we need to document this AI system" or "AI risk assessment for X", and after a conditional triage result.

**Name the matter if asked.** The skill checks `## Matter workspaces` in the practice-level CLAUDE.md, the team's practice profile. The feature is disabled by default for in-house users. If it is enabled and no matter is active, run `/ai-governance-legal:matter-workspace switch <slug>` or say `practice-level`.

**Expect seven steps.** The skill directs Claude to:

1. Read the practice profile and confirm that the impact assessment house style is populated.
2. Choose the fast or full risk track from the governance tier and the use case characteristics.
3. Run intake as a conversation rather than a form.
4. Classify the system under each regime in the regulatory footprint, covering tier, prohibited-practice exposure and applicable obligations, with primary sources cited.
5. Write the assessment in house style.
6. Diff it against the AI policy commitments.
7. Produce the output.

**Collect the results.** You receive an assessment document, a conditions list, and handoff flags for a privacy impact assessment (PIA) and for vendor review if needed. With an active matter, outputs go to `~/.claude/plugins/config/claude-for-legal/ai-governance-legal/matters/<matter-slug>/`.